**Model switches involving Claude Opus 5.6**

A model switch is a change of model partway through a conversation on the Messages API. When the switch goes to Claude Opus 5.6 or away from it, continue to send the complete conversation history with each request. The history may hold thinking blocks, which carry a model's reasoning, that the receiving model can't read. The API drops those blocks and does not bill for them.